**How to turn on Chat and Cowork unified for a whole Enterprise organization**

Chat and Cowork unified is the admin setting for the new unified Claude experience, which combines chat and Cowork on Enterprise plans. Organizations on zero data retention (ZDR), the HIPAA-ready configuration, or customer-managed encryption keys (CMEK) can't use it yet.

1. Check two capabilities. Chat must be on, since each conversation begins there, and so must Cloud code execution and file creation, since agentic work runs remotely. Cowork and Cowork in the cloud are not prerequisites, and the unified experience is meant to replace both over time.
2. Sign in to Claude as an Owner or Primary Owner.
3. Turn on Chat and Cowork unified.
4. Review the role list. If the organization has eligible custom roles, meaning roles with both Chat and code execution selected, a list opens with all of them selected. That includes roles where the setting had been turned off. Roles lacking Chat or code execution appear grayed out and unselected. Clear each role that shouldn't have access, then confirm.
5. Ask members who don't see the change right away to refresh the Claude app.

**Who receives it.** Members with the User, Admin, Owner or Primary Owner role get the new experience. A member on a custom role gets it only if that role also includes Chat and Cowork unified.

**What carries over.** Scheduled tasks and session history continue working, and nothing has to be updated or recreated. Scheduled tasks in the cloud may, however, wait for approval or finish without tools set to Needs approval. Turning off Cowork for a role or for the organization is a separate change, one that affects tasks on members' computers.